**I'm new to our Claude admin logs and found an entry called `cowork_live_artifacts_enabled`. What does it mean?**

It means the organization's "Live Artifacts in Cowork" setting was changed. That setting controls whether members may use and share the pages Cowork saves on their computer.

The entry comes from the Compliance API's activity list, `GET /v1/compliance/activities`. There, an activity of the kind `ClaudeOrganizationSettingsUpdated` reports edits to organization settings, and its `updates` array lists the settings that changed. When "Live Artifacts in Cowork" is among them, the array includes an object whose `type` is `cowork_live_artifacts_enabled`. Compare its `previous_value` with its `current_value` to read the change. Both fields are optional, and each one is a boolean or null.